**Briefing: the NVIDIA DOCA plugin in the Claude marketplace**

NVIDIA DOCA is a plugin listed in the Claude marketplace at claude.com/marketplace/plugins/nvidia-doca. It supplies NVIDIA DOCA skills for four kinds of work on applications: developing them, deploying them, operating them, and debugging them. The hardware it targets is BlueField DPUs and ConnectX networking devices.

The plugin is organized as a set of named skills, each scoped to one area of DOCA work. The skills shown in its listing include these six:

- doca-aes-gcm
- doca-argp
- doca-argus
- doca-bare-metal-deployment
- doca-bench
- doca-bf3-deployment

Two of these names are spelled almost alike but cover unrelated jobs.

The doca-argp skill concerns the DOCA Arg Parser, and it is meant for hands-on command-line work. It applies both to a shipped sample and to a new application that uses DOCA. Tasks in its scope include adding a flag, removing one, renaming one, and wiring up the parser's call sequence. That sequence begins with `doca_argp_init`, continues with registering the params, and then reaches `doca_argp_start`.

The doca-argus skill concerns the DOCA Argus Service, and it is meant for someone deploying or operating that service. Argus is a packaged runtime-security container that lives on the BlueField side. It watches two things for suspicious activity: the BlueField itself and the host attached to it.

A request to rename a command-line flag therefore belongs to doca-argp, while a request to deploy the runtime-security container on a BlueField belongs to doca-argus.